**A user ran a few turns with orchestration off, then switched it on again. Claude saw the full mode text earlier, so it just gets the short refresher now, correct?**

No, it gets the full text again. In Anthropic's Python orchestration mode example for the Claude API, `ModeAgent` sets `_mode_announced` back to `False` at the moment it delivers the exit notice:

```python
if self._exit_pending:
    self._exit_pending = False
    self._mode_announced = False
    due.append({"role": "system", "content": MODE_EXIT})
```

When the mode comes back on, the next user turn finds it unannounced and is followed by `MODE_ENTER`, the complete description, not the one-line `MODE_REFRESH`. The counter `_turns_since_reminder` resets to zero at the same time, so the refresher interval starts over. All three notices are mid-conversation system messages, which need a model and platform that support them.